A support lead on the Claude Team plan has built a workflow for drafting refund replies. Three teammates asked for it, and now a director wants the whole company to have it. These two requests call for two different actions on her skill, which is a package of knowledge and workflows for Claude.

Sharing suits the three teammates. It gives a skill to specific people (or, on Enterprise plans only, to groups) while the creator keeps control of it. Skill sharing works in both chat and Cowork.

Publishing suits the director's request. It submits the skill to the organization's library so that anyone in the organization can install it, and it hands the skill to the organization. To reach the entire organization, she publishes instead of sharing. Both actions are available on Team and Enterprise plans.